# Choosing a way onto Vertex AI or Bedrock in Claude Code: the April 2026 options

Teams that run Claude Code through a cloud provider gained two new entry points in early April 2026, along with two changes that affect how their sessions run.

**If the provider is Google Vertex AI,** Claude Code 2.1.98 (April 9, 2026) added an interactive setup wizard. It was reached from the login screen by selecting "3rd-party platform", and it covered GCP authentication, project and region configuration, credential verification and model pinning.

**If the provider is Amazon Bedrock powered by Mantle,** the route was an environment variable. Version 2.1.94 (April 7, 2026) added support for it, switched on like this:

```bash
export CLAUDE_CODE_USE_MANTLE=1
claude
```

**If responses seem to involve more effort after an upgrade,** check the default. The same 2.1.94 release raised the default effort level from medium to high for Bedrock, Vertex and Foundry users, and also for API-key, Team and Enterprise users. The `/effort` command controls the level, so anyone who preferred the earlier default could change it there.

**If many people run Claude Code in print mode,** consider the flag that 2.1.98 added to that mode, `--exclude-dynamic-system-prompt-sections`. Its stated purpose was better prompt caching across users.

| Need | Option | Arrived in |
|---|---|---|
| Guided Vertex AI setup | Login screen, "3rd-party platform" | 2.1.98 |
| Bedrock powered by Mantle | `CLAUDE_CODE_USE_MANTLE=1` | 2.1.94 |
| A level other than the new high default | `/effort` | default changed in 2.1.94 |
| Cross-user prompt caching in print mode | `--exclude-dynamic-system-prompt-sections` | 2.1.98 |

Running `claude --version` shows which version is installed.